Reps who prepare for many deals with Claude may settle on a favorite routine: a certain way of retrieving data, a set of analyses to run and a format for the results. That routine can be captured once by telling Claude to turn it into a Skill. Afterwards, asking for a sales prep artifact is enough for Claude to conduct the research and analysis on its own, working from fresh data each time.